**Q: My request uses a JSON schema. If I add `output_config` to a fallback entry, does it wipe out the schema?**

Only if you tell it to. With the `server-side-fallback-2026-07-01` beta header on the Claude Messages API, a `fallbacks` entry's `output_config` is combined with the request's one field at a time. Leaving out `format` keeps the request's `format`; setting `format` to `null` runs that attempt without one. Setting the entry's whole `output_config` to `null` drops both format and task budget and runs at the fallback model's default effort.

```json
{
  "fallbacks": [
    {"model": "<A>", "output_config": {"effort": "low"}},
    {"model": "<B>", "output_config": {"format": null}},
    {"model": "<C>", "output_config": null}
  ]
}
```

A keeps the schema; B and C don't.